The `disabled` and `between_tools` values of the Claude API `thinking` type both turn thinking off, but each works on different models. Claude Opus 5 accepts `thinking: {type: "disabled"}` at effort `high` or lower and returns a 400 when it is paired with `xhigh` or `max`. Claude Sonnet 5.5 answers `disabled` with a 400 and takes `{type: "between_tools"}` at effort `high` or below. Thinking cannot be turned off on Claude Opus 5.5, Claude Opus 5.6 or Claude Sonnet 5.6. Opus 5.5 leaves effort as the only control, and Sonnet 5.6 returns a 400 for `between_tools`.